Logs from a hiking-trail guide app show a puzzling failure. A background worker set the guide assistant's instructions, a second worker then tried to set exactly the same text, and the second request was refused with a 409. The developer had assumed that a change to nothing couldn't conflict.

In Claude Managed Agents (beta), the `version` sent with an agent update must match the agent's current version. The first worker's update changed the configuration and produced a new version, so the number held by the second worker had gone stale. A mismatch returns a 409 even when each field in the request already equals what is stored.

Resending the same request with the same old number will fail again. The recovery is to reread the agent, take its current `version`, and retry the update with that value.